`oauth_conditional_access` illustrates the manual control, one of three control kinds in claude.ai Security posture. A control is a recommended setting or practice, and a manual one takes its result from a person. The reason is access: Anthropic cannot read the setting. A setting that lives in another vendor's console is one such case. While no attestation (the person's recorded statement) is in effect, the result of a manual control is `not_attested`.